**Trying a plugin with a few people before a Team-wide release in Claude**

Claude Team plans offer no group setting for plugins, yet a small pilot is still possible. The method is to keep the plugin in your own account, share it with specific people, and add it for the organization and choose its availability only once the pilot ends. It depends on **User-created skills** or **Members can create plugins** being on. To put the plugin in your account, open your plugins page and use **Add > Upload plugin**.